An address such as `http://proxy.example.corp:3128`, starting with `http://`, is what the tunnel client and setup component of a Claude Enterprise MCP tunnel need in order to use a network forward proxy. Of the three proxy environment variables, two are ruled out. `HTTP_PROXY` must not be set, and there is no need for `NO_PROXY` because nothing except connections to Anthropic uses the forward proxy. The address belongs in the third:

```yaml
HTTPS_PROXY: http://proxy.example.corp:3128
```